To expose only selected tools from a remote MCP server to Claude, start with every tool switched off and then override the ones you want. This is allowlist mode in the beta MCP connector of the Claude Messages API. The blanket setting is `{"enabled": false}`, placed in the `default_config` field of the `mcp_toolset` entry. Per-tool exceptions go in the same entry's `configs` field, where each key is a tool name. Both fields are optional.